**Adding a workload identity to a Claude API organization**

An administrator who wants a named identity for a workload, one that workload identity federation rules can target, needs a service account in the organization. The Claude API creates one through a beta organization endpoint called Create Service Account. The request uses the POST method on the path `/v1/organizations/service_accounts`:

```
POST https://api.anthropic.com/v1/organizations/service_accounts
```

The new account belongs to the organization of whoever makes the call. An `org:admin`-scoped OAuth access token is the required credential, and an Admin API key will not work.